Your permission mode in Claude Code keeps two decisions while Bash sandboxing is on. It decides when a command tries to connect to a host you haven't allowed, and when Claude asks to run a command unsandboxed, such as after a failure. This holds in both sandbox modes and even with an empty list of allowed domains. A host can be refused before the permission mode sees it, by a denied domain, the `strictAllowlist` setting, or the managed `allowManagedDomainsOnly` setting.